Two complaints reach Lena, a platform engineer, during her company's trial of an AI coding tool. Good tips are getting lost in private messages, and each developer is separately wrestling with cloud logins.

Both appear among the pilot group's tasks in Anthropic's guide "Scaling agentic coding across your organization," which covers rolling out Claude Code. The pilot group is the initial set of 20-50 developers. For the first complaint, the guide recommends establishing a dedicated Slack or Teams channel for sharing best practices, troubleshooting issues and broader discussion. For the second, it recommends building wrapper scripts that handle authentication for third-party tools, such as AWS and GCP.

Lena opens a channel in the chat tool her company uses, invites the pilot developers, and begins writing an authentication wrapper script for the cloud provider they depend on.